**Q: My MCP server works best when the model knows a bit about how to use it. Can I pass along some plain-English advice somewhere?**

You can, through the `instructions` field. In the Model Context Protocol (MCP) specification version 2026-07-28, the `DiscoverResult` that a server returns for `server/discover` may include `instructions`, which is natural-language guidance for LLMs on how to use the server effectively. It sits in the result alongside `supportedVersions` and `capabilities`, as in this excerpt:

```json
{
  "instructions": "This server provides weather and resource utilities."
}
```

The field is optional, so a server can leave it out. Calling `server/discover` is also optional for clients, so a client that skips discovery does not get this response.